**Billing-related activity types in the Compliance API**

Among the `activity_types[]` values of Anthropic's Compliance API feed (`GET /v1/compliance/activities`), these four relate to billing:

- `payment_method_updated`: the organization's default payment method was updated.
- `payment_method_removed`: a saved payment method was removed from the organization.
- `platform_billing_upgraded_to_prepaid`: the organization's API billing was upgraded to the prepaid plan.
- `platform_cost_report_viewed`: the cost report was viewed.